`scope` is the field on an API key in Claude Admin API responses that says where the key can work. It has two shapes. For a key scoped to one workspace, it is `{"type": "workspace", "workspace_id": "wrkspc_..."}`, which includes the ID of that workspace. For a key scoped to the organization, it is `{"type": "organization"}`, and such a key can work in several workspaces.